**Q: Where does the test input get inserted into the prompt in a Claude eval? Code please.**

In the Python evaluation pipeline from the Claude Academy course "Claude with Amazon Bedrock", that happens in `run_prompt`. It places the test case's `task` field into the prompt template with an f-string, sends the prompt to Claude and returns Claude's output:

```python
def run_prompt(test_case):
    prompt = f"""
Please solve the following task:

{test_case["task"]}
"""
    messages = []
    add_user_message(messages, prompt)
    output = chat(messages)
    return output
```

Both `add_user_message` and `chat` are the course's own helper functions. The first adds the prompt to the `messages` list as a user message, and the second gets Claude's response. No grading happens in `run_prompt`; the function that calls it handles the score.